A developer at a fitness-tracking company is preparing an agent that will write weekly training summaries on a timer. The company uses Claude Platform on AWS. His AWS identity has managed policies attached, and he assumes they let him hand the agent a role that lives in a partner team's AWS account.

Both assumptions fail for scheduled deployments in Claude Managed Agents (beta). On Claude Platform on AWS, each run creates its session as the IAM role in the agent's `execution_identity` field. The IAM principal that sets this role on the agent needs `iam:PassRole` on that role, and no managed policy grants `iam:PassRole`. The role must also be in the same AWS account.

He asks his administrator for a role in the same account and for `iam:PassRole` on it. He then creates the agent with that role, since it can be set only at creation.